A product engineer knows that users leave after signing up, but each time he opens a coding session he either fixes one tiny screen or ends up redesigning everything.

The author of "A field guide to Claude Fable 5" starts almost every coding session with an exploration or brainstorming phase. Its purpose is to define the project's scope with intent and to avoid setting it too narrow or too wide. In this account of working with Claude Fable 5, the author notes that Claude often finds high-value approaches the author would have missed, and that it sometimes misses the forest for the trees.

An example prompt matches the engineer's problem: "Here's my rough problem: users churn after onboarding. Search the codebase and brainstorm 10 places we could intervene, from cheapest to most ambitious. I'll tell you which ones resonate."